Being required to report a breach before knowing what happened is a frequent result of a tight notification window in a customer's Data Processing Agreement. To answer such a clause on the processor's behalf, Claude is directed to find the regulatory floor under every regime that applies, support it with citations to primary sources, and set it beside the team's playbook position. The warning and the research steps come from the `dpa-review` skill in the privacy-legal plugin, published in Anthropic's claude-for-legal repository.